An intake decision let a marketing team go ahead with a new use case on one condition: affected people had to be told before launch. The program manager who logged it worries that the condition never reached the published policy.

The policy-monitor skill, part of the privacy-legal plugin in Anthropic's claude-for-legal repository, reads saved triage results whose outcome was PIA REQUIRED (a Privacy Impact Assessment is needed) or PROCEED. The sweep extracts what was approved and any conditions imposed that imply a public commitment, such as "disclosure to affected parties required before launch". It flags approved practices that the policy doesn't cover and conditions that require policy language. Her case fits the second flag, and it matches a kind of drift the skill describes: a use case marked conditional on a disclosure that the policy doesn't yet make.